The security policy of the anthropics/claude-ai-mcp GitHub repository names three kinds of security issue that should be reported. The first is vulnerabilities in Claude.ai's MCP Connector. The second is authentication or authorization bypass in MCP integrations. The third is data exposure through MCP tools or resources. MCP is the Model Context Protocol. The policy introduces the three with the word "include", and it directs vulnerability reports to Anthropic's responsible disclosure program.